A community volunteer who helps learners with practice tests has a practical doubt: her students write with pen and paper, so how could software ever mark their work? Pratham's Anytime Testing Machine (ATM), the nonprofit's Claude-based practice assessment system, starts from handwriting because it is designed for the conditions Pratham actually works in. The sequence has three steps. Students write their answers by hand on paper and photograph them. The system converts those images to text. Claude then evaluates the responses on three things: content, accuracy and expression. The learner keeps answering on paper, and the photograph is what carries the answer into the ATM, where it is graded against a structured rubric.